Four FFmpeg flags are listed as key for raw YUV video in the Zoom Video SDK Raw Video Capture example of the Zoom plugin in anthropics/knowledge-work-plugins. `-video_size WxH` gives the frame dimensions, which must match the captured frames. `-pixel_format yuv420p` declares the I420/YUV420 planar format. `-f rawvideo` marks the input as raw video with no container. `-framerate 30` supplies a frame rate that is assumed rather than read from the file.